**`used_percentage` and `resets_at` in Claude Code rate limit windows**

`used_percentage` and `resets_at` are provided by each of the windows `five_hour` and `seven_day` inside `rate_limits`, part of the JSON that Claude Code sends to a status line script on stdin. `used_percentage` is a value from 0 to 100. `resets_at` gives the moment the window resets, in Unix epoch seconds. These windows are for claude.ai Pro, Max, and Ultra subscribers, and `rate_limits` shows up only after the first API response.

```text
rate_limits.five_hour.used_percentage
rate_limits.five_hour.resets_at
rate_limits.seven_day.used_percentage
rate_limits.seven_day.resets_at
```